# How to locate protected resource metadata from an MCP client

An MCP client learns which authorization server to use from the MCP server's protected resource metadata, a document that contains the authorization server URL. These steps follow the example flow in the Model Context Protocol specification, version 2026-07-28.

**1. Send an MCP request with no token.** Expect HTTP `401 Unauthorized` from the MCP server. The response might carry a `WWW-Authenticate` header and might not, so handle both cases.

**2. Look for `resource_metadata` in the header.** If it is present, extract the URL and issue a GET request to it. The MCP server replies with the metadata, and no probing is needed.

**3. Without `resource_metadata`, probe well-known URIs on the MCP server.** Begin with the sub-path form, which includes the path of the MCP endpoint. For an endpoint at `/mcp`, the request is:

```http
GET /.well-known/oauth-protected-resource/mcp
```

Skip this probe when the MCP server is hosted at the root, where it does not apply.

**4. Try the root URI if the sub-path document is not found.**

```http
GET /.well-known/oauth-protected-resource
```

A server that hosts its metadata here returns it, with the authorization server URL inside.

**5. Stop probing after both attempts fail.** When the header gave no URL and neither well-known location has a document, the client has two options: abort, or use pre-configured values.

The specification requires clients to support both mechanisms. The header URL takes precedence when present, and the well-known URIs must be requested in the order shown. An MCP server only has to implement one of the two mechanisms.